The Pega Blueprint connector generates an application design through a single tool call, and that property is what lets Claude iterate on the design in dialogue. Claude can refine stages, expand data models, or reframe the workflow as the user talks through the application. It can then regenerate the design as the conversation evolves. The connector is listed in the Claude marketplace on claude.com.